**Simpler multi-turn conversations, as an experiment**

Making multi-turn conversations easier to write was the goal of an experimental API set that the TypeScript Claude Agent SDK shipped in release 0.1.54. To match the patterns of the Anthropic SDK, release 0.1.72 renamed that API's `receive()` method, which became `stream()`. The set was known as the v2 session APIs and consisted of `unstable_v2_prompt`, `unstable_v2_createSession` and `unstable_v2_resumeSession`.